**Claude ran out of tokens halfway through a tool call. Do I patch up the partial call myself?**

Retry the request with a higher `max_tokens` value to get the full call. When a Claude Messages API response stops with `stop_reason: "max_tokens"`, its last content block can be an incomplete `tool_use` block, the block that holds Claude's tool call.

This Python SDK pattern applies to requests without strict tools. Here `client` is your Anthropic client, and `messages` and `tools` are the values from the request that produced `response`:

```python
if response.stop_reason == "max_tokens":
    last_block = response.content[-1]
    if last_block.type == "tool_use":
        response = client.messages.create(
            model="claude-opus-5-6",
            max_tokens=4096,  # Increased limit
            messages=messages,
            tools=tools,
        )
```

With strict tools, retry after any `max_tokens` stop. Requests that enable Resumable Messages (beta) use that feature's steps instead.